The `"disabled"` thinking type fails on Claude Opus 5.6 (`claude-opus-5-6`). Sending `thinking: {"type": "disabled"}` through the Messages API produces a 400 error with this message:

```text
"thinking.type.disabled" is not supported for this model. Use "thinking.type.adaptive" and to minimize thinking, set "output_config.effort" to "low".
```

The change breaks code that moves over from Claude Opus 5, Claude Opus 4.8, 4.7, 4.6, 4.5 or 4.1, or Claude Sonnet 5. The fix is to change the type to `"adaptive"` or drop the `thinking` field (`Thinking` in C# and Go).